**Act 6 of the Research Desk workshop: "The standing desk"**

"The standing desk" is the sixth and final act of the Research Desk workshop, the `research-desk` project in Anthropic's anthropics/cwc-workshops repository, built on Claude Managed Agents. Unlike most earlier acts, it has no `TODO` stubs to fill in. Participants open **Deployments → Create weekly memo** in the web console and then click **Run now**. Deployments is a research-preview surface. The request behind it lives in `src/lib/preview.ts`, and when deployments return 4xx errors the workshop says to check that request shape against the current docs.